Downloading a zip, signing up for a new account and working out how to deploy used to take people a lot of time once their prototype was ready, according to Vercel's Chief of Software, Andrew Qu. Vercel's answer lets someone working in Claude say "I want this on the web" and receive a shareable link at once. Claiming the deployment into a personal Vercel account can wait until later. This workflow is provided by the Deploy to Vercel skill.